Scores for a podcast show-notes generator on the Claude API jumped in round four, and a producer reading the results page cannot tell what was edited. The developer considers adding a few favourite snippets from the run conversations as illustration.

Claude Platform's eval hillclimb tries a change each round and describes it in a file named `change.md`. A results page beyond `report.html` documents each round with two items: the first line of that round's `change.md` and the round's diff. Together they tell the producer what round four changed. The snippets are restricted, however. Transcript lines may be quoted only where `change.md` already quotes them, which fits the rule that the session proposing changes reads no transcripts itself. All other conversation text stays behind links.